**I get `Can't list this host's sessions.` from `/resume` in a Claude Desktop SSH remote session. I assumed it was a network glitch, but is it?**

That message points to the host's configuration. It means that the host doesn't hold the session to Amazon Bedrock. Start with the host's managed settings, and check whether they lack both `"parentSettingsBehavior": "merge"` and an `allowedProviders` list. If that isn't the cause, check the log. A dropped connection gives a different message in Claude Desktop, `Couldn't load sessions from the host.`, which is the one to answer by selecting **Try again**.